A chief operating officer at a private fund knows that several investors negotiated their own terms. He wants to confirm that the administrator charged each of them correctly and calculated the carry properly.

Anthropic's guide "The AI investment firm" describes a method for recalculating fees, carry, and waterfalls. The terms from side letters and from the LPA (limited partnership agreement) are placed in a structured table. With that table in place, code recomputes management fees, incentive fees, and carry from the fund documents, working investor by investor.

Claude's role comes after the calculation: it explains any differences between the recomputed amounts and the administrator's figures. The officer ends up with numbers that code derived from the fund documents for each investor, along with Claude's explanation wherever the administrator's figure differs.